**Q: I came across a folder called `docket-watcher` in Anthropic's claude-for-legal repo. What is it, and can I run it as is?**

The `docket-watcher` directory in the anthropics/claude-for-legal GitHub repository is a Claude Managed Agent cookbook, meaning a template that a platform team deploys through `POST /v1/agents`. The agent monitors court dockets for the matters in an active litigation portfolio. It shares its source with the `docket-watcher` agent in the litigation-legal Claude Code plugin, so the managed version and the plugin version are the same agent on two surfaces.

You can't run it in production unchanged. Its README calls it a starting point and says it will not work in production until you adapt it: set the MCP URLs, load the portfolio, configure jurisdiction rules, wire delivery and set the schedule.